Aiko is planning an agent for a game studio's PHP build dashboard. It should remember earlier runs, split work among several agents, notify the dashboard of events and run in a sandbox that the studio hosts. She was about to sketch all of it herself.

Claude Managed Agents has features for each item, and the Anthropic PHP SDK added them in stages:

| Version | Date | Added |
|---|---|---|
| 0.17.0 | 2026-04-23 | Memory, as a public beta |
| 0.20.0 | 2026-05-06 | Multiagents, outcomes, webhooks, vault validation |
| 0.23.0 | 2026-05-19 | Self-hosted sandboxes with sandbox helpers |
| 0.29.0 | 2026-06-09 | Deployments, environment variable credentials |

Her four requirements are all present from 0.23.0. If she also wants deployments or environment variable credentials, the minimum rises to 0.29.0. Memory was a public beta when it was added.